A choice between 5x and 20x appears whenever a person subscribes to the Max plan for Claude. These two options are the plan's usage tiers. A brand-new user sees them after selecting the Max option during onboarding, while an existing free or Pro user sees them after selecting "Upgrade to Max." In every case the tier is chosen before the subscription or upgrade is confirmed.